**Reference: where oncall-kit records setup decisions**

The oncall-setup skill in Anthropic's oncall-kit repository has Claude keep decisions in files that humans can review. Four files hold much of what Phases 1 (Mine) and 2 (Interview) produce.

**`alert-coverage.md`** sits at the repo root and holds the Phase 1 report on the team's alerting. It lives there permanently, and later post-incident proposals and decisions are appended so that declined proposals aren't re-proposed.

**`ONCALL.md`** is the policy file. At the end of the Interview, Claude writes the answers into it from `templates/ONCALL.md`, replacing every `{{...}}`. A field that no question block covered, such as handoff cadence, gets a sensible default marked `(proposed)` and is listed at the gate. Blanks are never left, and a default is never presented as the user's decision. The human signs off the posted diff.

The file also records the fallback for a page-severity finding that can't page. The team picks an @-mention of the escalation group, a post to an always-watched channel, or a hold for the morning log, the last being sane only with no off-hours expectations. Slack @-mentions don't penetrate Do-Not-Disturb, so that route gives business-hours-grade coverage, and Claude says so before the choice. No fallback is invented mid-incident.

**`STACK.md`** maps capabilities to connected tools. If it binds no `pager`, or if a page call fails, the fallback applies. Its access posture, along with `ONCALL.md`, records an opt-in to the alert-editor extension, a separate additive-only write credential to the alerting tool.

**`lessons.md`** logs every write made under that extension. Claude may create a new rule after explicit per-rule approval in the channel and may never modify, delete or silence an existing one.